The endpoints `/v1/agents`, `/v1/sessions`, and `/v1/environments`, which belong to Claude Managed Agents (beta), are not eligible for zero data retention (ZDR). One exception exists: self-hosted Managed Agents under Legacy ZDR. A session is a stateful resource, and its transcript persists until you delete it. This data handling status also covers event deltas, the live text previews on session streams.